Nearly every field came back empty, and a developer at a music-lesson booking site suspects a broken query. He asked for Claude usage per model and got eighteen `null` values around a single model name.

The query is fine. Each usage row from the Usage and Cost Analytics API (beta) has a `group` object listing the dimensions, which are the attributes a report can be broken down by. Its fields are `product`, `model`, `context_window`, `inference_geo`, `speed`, `slack_channel_id`, `claude_tag_category`, `claude_tag_user_id`, `rbac_group_id`, `workspace_id`, `service_tier`, `user_profile_id`, `agent_id`, `environment_id`, `deployment_id`, `session_id`, `actor`, `actor_type` and `api_key_id`.

A dimension stays `null` unless the request groups by it. With `group_by=["model"]` in the Python SDK, only `model` holds a value, such as `claude-sonnet-5`. To fill another field, such as `actor`, he adds it to the grouping, which accepts up to five dimensions.